**Q: My understanding is that even with Claude Code, we should hang on to the security tooling we already run. Is that what Anthropic says?**

Yes, that matches Anthropic's position. In its guide "Scaling agentic coding across your organization," Anthropic says that Claude Code can help write more secure code, and in the same sentence recommends using it alongside a team's existing security tools rather than replacing them. The guide treats Claude Code as an addition to the security setup a team already has. If you are planning a rollout, the recommended arrangement is to keep your current security tools in place and add Claude Code next to them.